Planning a Rails assistant for a campsite's booking desk, the lead developer lists what the app needs from Claude: ordinary question-and-answer calls now, and later a way for Claude to use tools such as a pitch-availability lookup. Which Anthropic pieces exist in Ruby?

The Ruby SDK, installed with `gem install anthropic`, supports the Claude API. That covers the ordinary calls:

```ruby
require "anthropic"

client = Anthropic::Client.new
message = client.messages.create(
  model: :"claude-opus-5-6",
  max_tokens: 16000,
  messages: [{ role: "user", content: "What should I pack for two nights in a tent?" }]
)
```

For the tool work, the same gem includes a tool runner, reached through `client.beta.messages.tool_runner()`. It is in beta, as the `beta` namespace in the call shows.

One piece is missing: the Agent SDK is not yet available for Ruby. A plan for a Ruby codebase should rest on the Claude API and the beta tool runner instead.